Summarization or assistant behavior in a Zoom Team Chat or chatbot integration points to a sample that serves as a reference for assembling prompts and shaping responses. That choice brings a requirement, since latency and fallback design must be stricter. Among the four shapes in the Team Chat sample comparison of the partner-built Zoom plugin (Anthropic's knowledge-work-plugins GitHub repository), this description belongs to the LLM-enhanced bot, where LLM means large language model.